**The 100-plugin cap in Claude Tag Bundle events**

At most 100 plugins fit in each of `plugin_ids_added` and `plugin_ids_removed` on the Activity Feed's `ccr_agent_proxy_profile_updated` event, so a larger Bundle change gets cut. Gaps can have other causes too: an entry removed from the Bundle that wasn't a valid plugin ID, or a customer-managed encryption key that the organization uses or couldn't be checked for, which can leave both lists empty. The event warns of possible gaps by setting `plugin_ids_incomplete` to `true`, and if that field has no value, the changed plugins aren't named. Claude Enterprise organizations alone can use the beta Claude Tag API.